**Enterprise Admin API key ownership in the Claude Tag API**

An Enterprise Admin API key is the credential that authenticates requests to the Claude Tag API, the beta interface that Claude Enterprise organizations use to configure and audit Claude Tag (Claude working as a teammate in Slack). The key is the property of the organization. The person who created it does not own it, so that person's departure has no effect on it: requests made with the key continue to succeed after its creator has left.